A local historian has photographed dozens of old parish newsletters and also holds a few scanned PDFs of council minutes. She wants to find every mention of one family name, but pressing Ctrl+F turns up nothing, because each page is only a picture of words.

GetSearchablePDF, a connector listed in the Claude marketplace, is meant for this kind of file. It turns scanned PDFs into searchable PDFs within the chat. It does so by adding a text layer, meaning machine-readable text attached to the page image, so the words can be searched, selected and copied.

The connector accepts images as well as scanned PDFs, in PNG and JPEG formats, which covers her photographs too. Once the text layer is there, she can search for the surname and copy the passages she needs into her notes.